**I assumed Workforce Identity sign-in in Claude Desktop on 3P always has to pop open a browser. We use Entra ID. Is that really the only option?**

No. When Microsoft Entra ID is your identity provider, Workforce Identity sign-in to Google Cloud's Agent Platform (formerly Vertex AI) can run through the OS identity broker on Windows and macOS, replacing the system browser. Set `inferenceVertexWorkforceAuthFlow` to `broker`.

With the broker, the `issuer` in `inferenceVertexWorkforceOidc` must take this form:

```
https://login.microsoftonline.com/TENANT_ID/v2.0
```

The app's sign-in then needs no loopback redirect URI (the `http://127.0.0.1` callback address that the browser flow uses). The Google side doesn't change: Claude Desktop still exchanges the token for a Google Cloud access token at `sts.googleapis.com`.